What should a handler do with a Claude API error whose code it has never seen? It should treat the error according to its `type` or HTTP status, exactly as it would an error that has no code, because the set of codes can grow. Codes appear on only some errors, and each one names one specific cause among the several that a `type` may cover. The value is read from `error.details.error_code`, and every code is listed under `ErrorDetails` in the API reference.